**We're a small HR team, not a sales org. Going by how the Airtable plugin for Claude is pitched, is Airtable meant for agents doing work like ours too?**

Yes, HR is one of the uses named. The Airtable plugin's listing in the Claude plugin marketplace describes Airtable as "the database and operations layer for your agents," and it applies that description whether the agents are running product, marketing, sales, ops, HR, or a custom business app. Sales is one entry among six in that list, with HR sitting beside it. That characterization of Airtable is the listing's own, offered as the background for a plugin that lets Claude create bases and schema and work with records.